**`404` for one workspace of a connected Slack Grid**

A lookup by Slack ID can fail with `404` even though an owner has connected the Enterprise Grid that contains the workspace. The beta Claude Tag API for Claude Enterprise gives that status when a Grid workspace has no settings record, that is, isn't set up. Timing and count both matter: setup happens shortly after the connection, and it covers at most 200 workspaces. Connecting a lone workspace differs, since that act sets the workspace up. The limit belongs to Enterprise Grid workspace setup.